# Comparison: Operating Charts and Valuation Charts in Initiating-Coverage Task 4

Task 4 (Chart Generation) of the initiating-coverage skill, in the `anthropics/financial-services` repository, draws charts both from the financial model and from the valuation. Its chart-type guide recommends different forms for different subjects, while the accuracy and naming rules apply to all of them.

| Chart type | Operating or market uses | Valuation or statistical uses |
|---|---|---|
| Line | Revenue, margin and stock price trends | None listed |
| Stacked area | Revenue by product, market size composition | None listed |
| Stacked bar | Revenue by geography, quarterly breakdowns | None listed |
| Heatmap | None listed | DCF sensitivity, correlation matrices |
| Horizontal bar | None listed | Valuation football field, peer rankings |
| Waterfall | Revenue bridges, margin analysis | DCF build-up |
| Scatter/bubble | Competitive positioning | Growth vs. valuation |
| 2×2 matrix | Competitive positioning, product portfolio | None listed |

DCF stands for discounted cash flow.

**Shared accuracy rules.** Whichever type is used, the plotted data has to agree with the financial model and the valuation. Units and labels such as $ millions or percentages must be correct, the scale and range must be appropriate, time periods must be consistent from chart to chart, and calculations must be verified.

**Shared naming rule.** Files follow `chart_[NUMBER]_[DESCRIPTION].png`, with numbers assigned sequentially by where the chart appears in the report and not by when it was made. Two examples, one from each column, are `chart_03_revenue_by_product_stacked_area.png` and `chart_28_dcf_sensitivity_heatmap.png`.